**A handbook that only some Claude API calls need**

A product handbook may run long while each customer question touches a single chapter. Sending the whole text on every Claude API call pays for many unread pages. The fix is to let the model fetch chapters as needed, by placing the handbook behind a tool or skill. Check usage first: when calls typically read most of the handbook, prompt caching already makes the inline copy inexpensive. Then run the eval, and revert the move if accuracy drops on questions decided by a rule that the model failed to look up.